`tasks/result` retrieves the result of a completed task in SEP-1686, the Model Context Protocol Tasks proposal created 2025-10-20 that records the experimental feature of the `2025-11-25` specification. If the task is in any status other than `completed`, the receiver (the side executing the task) MUST reply with JSON-RPC error `-32602` (Invalid params). For a task still being processed, the response can look like this:

```json
{
  "jsonrpc": "2.0",
  "id": 72,
  "error": {
    "code": -32602,
    "message": "Cannot retrieve result: Task status is 'working', not 'completed'"
  }
}
```